An insurer's engineering group has three model proxies, inherited from three acquisitions. A developer building a claims-triage agent on a self-hosted Claude Managed Agents server must connect to one and needs to tell the server which request shape it speaks.

The server supports such proxies, called model gateways, through `inference.provider: gateway`. The setting `inference.gateway.format` takes one of three values:

| Format | The gateway accepts |
| --- | --- |
| `anthropic-messages` | Claude API requests, but with short-lived tokens, a credential in another header, or its own model IDs |
| `bedrock-invoke` | Amazon Bedrock's InvokeModel format |
| `vertex-raw-predict` | The `rawPredict` format of Claude Models on Google Cloud (Google managed) |

The developer checks which requests the chosen gateway accepts and sets the matching value. A gateway that takes plain Claude API requests with one long-lived credential needs none of these, and the server keeps the default `anthropic` provider.